"Transcription Bot (Linux)", a guide in the partner-built Zoom plugin for Claude, lists three skills as needed. The primary one is meeting-sdk/linux, which covers the headless meeting bot. The second, zoom-rest-api, is used to get meeting details and OBF tokens, the tokens that let the bot join external meetings. The third, zoom-oauth, handles JWT token generation for authenticating the Zoom Meeting SDK.